A senior estimator expects the buyer to push back on price tomorrow. Before the call he wants to see how far he can come down, and he does not want that cushion hidden inside material or machine costs.

Step 6 of the quote-build skill in Anthropic's Claude for Manufacturing plugin covers this. Margin is applied per the plant's configured rules and is "shown as its own line and never buried." The skill's reason is that an estimator negotiating needs to see exactly how much room they have.

The margin line appears on the internal cost-basis sheet, the document the estimator keeps and defends. It never appears on the customer-facing quote, and a customer quote block that contains the word "margin" in any form is rejected and rewritten before anything is sent.